**How `supplier-quote-request` gets its candidate suppliers**

Candidates for the `supplier-quote-request` skill come from the plant's approved supplier list, organized by commodity. If a NetSuite or Infor M3 ERP connection is live, the instruction is to pull the vendor list from there, leaving only the question of which vendor is approved for what. Lists that already exist are requested as documents and not rebuilt through conversation. The same setup step also records certified standards, standard supplier quality clauses and standard commercial terms. It is Step 8 of the `onboarding` skill in the Claude for Manufacturing plugin.